# How to spend your first hour with the Claude API

These steps take a developer on a personal laptop from no setup to a working integration.

**1. Create a Claude Console account.** The Claude API has two prerequisites: an account at `https://platform.claude.com/` and some way to authenticate.

**2. Experiment before writing code.** The Claude Console includes a playground at `platform.claude.com/playground`, where you can try the API in your browser.

**3. Sign in from your terminal.** For code that runs on your own computer, authenticate through the CLI:

```bash
ant auth login
```

That choice is tied to where the code runs. When the project moves to CI or to a server with an identity provider, switch to Workload Identity Federation. Anywhere else, use another method, such as App Attest for an iOS or macOS app or a Developer API key. On a cloud platform, use that platform's own credentials.

**4. Find out which models exist.** The Models API, `GET /v1/models`, lists the available Claude models along with their details.

**5. Adopt an official client SDK.** Anthropic's SDKs manage the authentication, `anthropic-version` and `content-type` headers automatically. They also give you type-safe request and response handling, built-in retry logic and error handling, streaming support, request timeouts and connection management. One header stays in your hands: with a Developer API key scoped to the organization, you pass `anthropic-workspace-id` yourself.